A legacy workspace key on Claude Platform works only in the workspace where it was created, and its successor usually should reach no further. If a support bot's old key lived in one workspace and the bot needs no other, its new personal or service account key is limited to that same workspace. A tool that has to call the Claude API in several workspaces is the exception. The setting that expresses this choice is the key's scope: one workspace, or the organization.